# Code review: a Claude Code configuration change, checked against 2.1.359

A teammate working in the `web/` subfolder of a repository proposed these permission rules and three related edits. The comments refer to Claude Code 2.1.359 (January 5, 2027).

```json
{
  "permissions": {
    "deny": ["WebFetch(domain:.example.com)"],
    "ask": ["WebFetch(domain:example.org:*)"]
  }
}
```

**Comment 1, the WebFetch rules.** These read as intended. The release made `permissions.deny` and `permissions.ask` treat a leading dot, as in `.example.com`, as the site together with its subdomains. It made a trailing `:*` mean every port, so the ask rule covers `example.org` on any port.

**Comment 2, `autoMemoryDirectory` in `web/.claude/settings.local.json`.** Please move it. Since 2.1.359 this setting is ignored in a subfolder's own local file and belongs in the repository root's file. The same subfolder file also stopped granting outside folders whenever `blockReadsOutsideWorkingDirectories` or `blockWritesOutsideWorkingDirectories` is on. Use `/add-dir` for those folders.

**Comment 3, a short `soft_deny` list in user settings.** The description says that this list replaces auto mode's built-in rules. It will not, because 2.1.359 made `soft_deny` and `hard_deny` lists in user settings add to the built-in rules. Supply the list through `--settings` or managed settings if replacement is the goal.

**Comment 4, `disableBundledSkills`.** The setting reaches further than the description assumes. The release extended it, along with `CLAUDE_CODE_DISABLE_BUNDLED_SKILLS`, to skills that come in built-in plugins, so `/plugin-authoring` would be turned off as well.